**Comcast and Booz Allen in Project Glasswing**

Comcast and Booz Allen are two organizations whose security teams used Claude Mythos-class models through Anthropic's Project Glasswing. According to an Anthropic article dated October 6, 2026, those teams used the models to find, validate, and fix vulnerabilities that their existing scanners had missed. The work included finding exploit chains in their codebases, as the article's title indicates: "How Comcast and Booz Allen use Claude Mythos to find exploit chains and secure their codebases."